**Low severity in Claude Security: purely theoretical, or what?**

A Low rating in Claude Security is defined by small impact and demanding preconditions. The impact is limited, and the attacker needs a login or network proximity, plus special conditions that are outside their control. A timing side-channel that requires network proximity and thousands of requests is the typical example. Medium also covers limited impact, but with only one realistic precondition, such as a login. Claude Security, in beta for users on Enterprise plans, assigns the level per finding, drawing on the project's threat model.